**Identifying a file uniquely on the Claude API**

A string such as `file_011CNha8iCJcU1wXNR6q4V8w` uniquely identifies a file on the Claude API. Code that stores or validates these strings cannot count on them keeping today's appearance, since both their length and their format may change over time. A database column sized exactly to the example, for instance, could stop fitting. The identifier appears as the `id` field in each FileMetadata object that the List Files endpoint, `GET /v1/files`, returns in its `data` array.